**Q: With model, thinking and effort all varying at once, how does the eval-audit-and-sweep skill keep its sweep charts readable? I'd have guessed each dot gets a little label.**

The dots get no labels. Anthropic's eval-audit-and-sweep skill, from the "Picking the Right Model" workshop, encodes every dimension of the sweep grid as a visual channel instead of a text annotation. Colour stands for the model, with one colour per family. Line style stands for extended thinking: solid when it is off, dashed when it is on. Marker size stands for effort: small, medium and large for low, medium and high. Text labels are avoided because, in practice, several cells (model and parameter combinations) land on top of each other on at least one axis and the text collides. The example skeleton, meant to be adapted, defines:

```python
LINESTYLE = {"off": "-", "on": "--"}
EFFORT_SIZE = {"low": 7, "medium": 11, "high": 16}
```